**Keeping inference credentials from leaking through a Claude Desktop configuration URL**

If the endpoint that serves Claude Desktop's per-user configuration fails to authenticate callers, or authorizes them too loosely, anybody able to reach its URL can obtain the inference credentials in the response. Public exposure is unnecessary, since only managed devices need to connect. Placing the endpoint in a VPC, on the corporate intranet, or behind a zero-trust access proxy keeps it off the public internet, and that private placement is the recommended hosting for a bootstrap server.